**We serve Claude to our customers through the Claude API today and might move to the Anthropic managed option on Google Cloud. Would we lose any models for Enterprise Frontier Safeguards?**

You wouldn't lose any. For Enterprise Frontier Safeguards (EFS) on customer traffic, where eligible customers' safety data sits in a bucket that you or they hold, the Claude API and Claude Models on Google Cloud (Anthropic managed) have one identical list of 16 supported models. It breaks down into three Fable models, seven Opus models, four Sonnet models and two Haiku models. Support on both platforms is in beta and goes through the Messages API. Check the variant name carefully, because Claude Models on Google Cloud (Google managed) is a different platform and lists just three Claude Fable models.